**Five nits per review**

At most five nits, the minor comments about style and naming, are reported in a single AI review, and any beyond that are reduced to a count. The higher label, Important, applies only when a finding would break behavior, leak data or breach a policy. Two things go unreported altogether: generated files (those under `src/gen/` in the example) and whatever CI already enforces. These rules are written into the example review policy file, REVIEW.md, shown in "The AI-native SDLC playbook", Anthropic's August 2026 guide to using Claude throughout the software development lifecycle.